**Q: Lots of CloudFormation stacks in this AWS account. Which one holds Anthropic's access to our EFS bucket?**

Check the deploy command that was used to set up the bucket, since the stack's name is in it. For an Amazon S3 bucket connected to Enterprise Frontier Safeguards (EFS, in beta), the name takes one of two forms:

- `anthropic-storage-<RoleDigest>`
- `anthropic-storage-<organization ID>`, for a setup with fixed role names

Deleting that stack removes Anthropic's access. Your bucket and its key both survive the deletion.

Do it only as the last step of retiring the bucket, after the storage destination's delete has finished or your Anthropic account team has told you to continue. Deploying the template again afterward won't give Anthropic its access back.